**Why one teammate picked an organization and another did not**

Two colleagues sign in to Anthropic's `ant` CLI for the first time. One selects only a workspace, while the other selects an organization and then a workspace. The difference is membership: the organization step applies to people who belong to more than one organization, and it comes before the workspace step. Both selections are part of the first browser sign-in for the Claude API started by `ant auth login`.